An environment's network policy can block the host of an MCP server that an agent uses. For a Claude Managed Agents deployment (beta API), meaning an agent configured with an environment and an optional cron schedule, a scheduled run that fails on such a block can auto-pause the deployment. The cause lies in the conflict between the agent's MCP server host and the environment's policy. The paused deployment reports it with a `paused_reason` of type `"error"` whose `error.type` is `mcp_egress_blocked_error`.